The orchestrator is an optional part of a Claude Code self-hosted environment that starts on-demand runners. When the environment has a self-hosted Agent Proxy (a public beta proxy in your network between sessions and the services they call), the orchestrator polls Anthropic directly and doesn't go through the proxy. Runners behave differently: by default they register and poll through the proxy.